**Wait for another review, or stop waiting?**

Hana leads a mobile team that uses Code Review on its pull requests. Occasionally a review failed, and she could not tell whether another attempt was coming or whether the team should move on.

Claude Code 2.1.311 (October 26, 2026) brought two Code Review improvements, both visible in the pull request's check run. First, a review whose session fails to start because of a transient server fault is retried once automatically, and its check run says so. Second, when the model still can't analyze a change on the automatic retry, the check run says that no further automatic review will start. Hana reads the check run before deciding. A notice of the retry means she can wait, and the second message means no more automatic reviews are coming for her to wait on.